**Can I make `@` mentions in Claude Code pass only the path and not the file's contents?**

Yes. Use the `CLAUDE_CODE_DISABLE_FILE_MENTIONS` environment variable, which Claude Code 2.1.299 (October 14, 2026) added. An `@` file mention points Claude at a file from your prompt. With this variable in effect, Claude gets the path of each mentioned file instead of the file's contents, and it reads the file with its file tools.

The name may suggest that mentions stop working, but Claude still learns which files you meant. What changes is what it's handed: a path to read, not the contents. Check with `claude --version` that you are on 2.1.299 or later.